# Decision guide: which control turns off web search in Cowork?

Web search in Cowork (local mode), the local Cowork sessions in Claude Desktop, follows the organization's web search setting. Applying the HIPAA configuration on a Claude Enterprise plan leaves that setting as it was. If search is on and your organization's own policy forbids it, choose a control by scope.

**Everyone in the organization, in chat and Cowork.** Ask an Owner to open **Organization settings > Capabilities** and turn off **Web search** under **Data sources**.

**Cowork tasks and Code tab sessions on managed computers.** Add `disabledBuiltinTools` to the Claude Desktop policy, the settings that your device management tool installs on each computer. The value is a list of tool names written as a string. On macOS, add it to the profile for the `com.anthropic.claudefordesktop` preference domain:

```xml
<key>disabledBuiltinTools</key>
<string>["WebSearch"]</string>
```

On Windows, add it under `HKLM\SOFTWARE\Policies\Claude`:

```reg
"disabledBuiltinTools"="[\"WebSearch\"]"
```

Search stops on that computer after the member restarts Claude Desktop. Check the value before you deploy it, because Claude Desktop turns off every built-in tool when it can't read the value as a list.

**A control that doesn't do this job.** The **Allow network egress** toggle, also in **Organization settings > Capabilities**, limits the virtual machine (VM) where Cowork runs shell commands, and it covers code execution in chat too. Web search and connectors don't pass through the VM, so turning the toggle off leaves both unrestricted.